Mitratech Legal, a plugin in the Claude marketplace for Mitratech TeamConnect, covers invoice work among its abilities. Its listing states that the plugin lets Claude review TeamConnect invoices together with their line items. The listing adds that Claude can look up timekeeper rates and hours through the same plugin.